**Worked example: a long session in Claude Code 2.1.141**

A developer using Claude Code 2.1.141, Anthropic's agentic coding tool, wants a refactor carried through until the tests pass.

She begins with `/goal`, a command added in 2.1.139, and sets passing tests as the completion condition. Claude keeps working across turns until it is met, while an overlay panel shows live elapsed time, turns and tokens. `/goal` works in interactive mode, with `-p`, and in Remote Control.

Remote Control turns out to be disabled. Her shell has `ANTHROPIC_API_KEY` set, and since 2.1.139 that variable, `apiKeyHelper` or `ANTHROPIC_AUTH_TOKEN` turns off Remote Control, `/schedule`, claude.ai MCP connectors and notification preferences, despite her Claude.ai login. Unsetting the key makes them available again.

To review progress she opens the transcript view and uses navigation keys from 2.1.139: `{` and `}` jump between user prompts, `?` shows keyboard shortcuts, and `v` toggles the shortcut panel. The mouse wheel feels slow, so she runs `/scroll-speed` and adjusts it against a live preview.

As the conversation grows, she opens the Rewind menu and chooses "Summarize up to here", new in 2.1.141. Earlier context is compressed and recent turns stay intact.

To see her other sessions in this project, she opens agent view, a Research Preview listing sessions that are running, blocked on her, or done, scoped to the directory:

```bash
claude agents --cwd <path>
```

One glitch has appeared in several sessions this week, so she reports it with `/feedback` and includes the last 7 days of sessions; the other option is the last 24 hours.